After a deploy, a grant-writing assistant forgets which supporting documents each Claude agent was given, because it tracked them in an in-memory map that the restart wiped.

The map is unnecessary, since Claude Managed Agents can report this itself. Items attached to a session (one running conversation with an agent), such as uploaded files, are called resources, and the platform lists them on request. The Anthropic Go SDK exposes the beta call `client.Beta.Sessions.Resources.List`, which takes the session ID and a `BetaSessionResourceListParams` struct that can be left empty:

```go
listed, err := client.Beta.Sessions.Resources.List(ctx, session.ID, anthropic.BetaSessionResourceListParams{})
if err != nil {
    panic(err)
}
for _, entry := range listed.Data {
    fmt.Println(entry.ID, entry.Type)
}
```

The entries are in the result's `Data` slice. Each one carries an `ID` that identifies the resource and a `Type` that says what kind it is.